Five credentials from the Zoom Marketplace app are required to send Team Chat messages under a bot's identity, per the `build-zoom-team-chat-app` skill in Anthropic's knowledge-work-plugins repository. Two are shared with the user-level Team Chat API: the Client ID and Client Secret. Features → Team Chat Subscriptions holds the Secret Token, Features → Chatbot → Bot Credentials holds the Bot JID, and App Credentials → Development holds the Account ID. The skill lists those last three for the Chatbot API.